`OTEL_LOG_TOOL_CONTENT=1` makes Claude Code log tool content in OpenTelemetry trace spans, which it doesn't do by default. Claude Code adds a `tool.output` span event to the `claude_code.tool` span. That event can contain raw file contents, Bash command output, and results from MCP tools, WebFetch and WebSearch. Each attribute is truncated at the content limit, 60 KB by default. Tool content also reaches spans through `new_context`, whose gate differs per span, so filter or redact these attributes in the backend as needed.